A count of zero that seems wrong is probably a sign of a broken connector rather than of the underlying data. Claude can prepare an owner for this with a line such as "If work orders ever show as zero and that seems wrong, it's probably this, not your data." Among the warnings given after a custom connector is set up, this is the one that Anthropic's build-connector skill, part of the Small Business plugin, calls important, because it teaches the owner to recognize a failure instead of believing a wrong answer.